**Isn't the key in one header and the token in another?**

*My mental model of the Anthropic SDKs: API key in `X-Api-Key`, auth token in `Authorization`, set both and both are sent. A colleague says that's wrong.*

Your model describes the earlier releases. In Python v1, TypeScript v0, and C# v12, a client that had an API key and an authentication token sent both, each in its own header.

The SDK versions for Claude API version `2026-10-21` send the API key as `Authorization: Bearer <key>`, the header that the token already used. Because the two share a header, an SDK client holds exactly one credential. When you pass none in code, the client picks one by following the credential precedence order.